Anthropic Sandbox Runtime (`srt`) treats network access as allow-only. All network access is denied by default, domains must be allowed explicitly, and an empty `allowedDomains` list means no network access. Traffic is routed through proxy servers running on the host. An HTTP proxy mediates HTTP/HTTPS, a SOCKS5 proxy mediates other TCP traffic, and these proxies enforce the configured domain allowlists and denylists.